"Extensions are disabled on this device" is the message an IT administrator looks for when checking that desktop extensions are off on a managed computer. It shows in Claude Desktop after quitting and reopening the app and then visiting the **Extensions** page in **Settings** (https://claude.ai/desktop/settings/desktop/extensions) from a browser on that machine. The message proves nothing about the device setting when an Enterprise organization blocks all extensions (a beta control), because it appears either way; a diagnostic report is the check in that case. Otherwise, it confirms the device key `isDesktopExtensionEnabled` set to `false`.